**Q: After writing a tool function for my MCP server, is there a register step I'm missing? And do I have to check argument types myself?**

The MCP Python SDK handles both. The `@mcp.tool` decorator registers the tool automatically, and the type hints on the function's parameters provide automatic validation. In this version 1 example, the decorator does the registering and `doc_id: str` supplies the type:

```python
from mcp.server.fastmcp import FastMCP
from pydantic import Field

mcp = FastMCP("DocumentMCP", log_level="ERROR")
docs = {"spec.txt": "These specifications define the technical requirements for the equipment"}

@mcp.tool(
    name="read_doc_contents",
    description="Read the contents of a document and return it as a string."
)
def read_document(
    doc_id: str = Field(description="Id of the document to read")
):
    if doc_id not in docs:
        raise ValueError(f"Doc with id {doc_id} not found")
    return docs[doc_id]
```

The function still checks for itself whether the document exists. `FastMCP` is named `MCPServer` in version 2, where this import fails.